**Will Claude just fire off emails from my Outlook without checking with me first?**

Outside two approval modes, it asks first. With the Microsoft 365 connector, in chat and in Cowork, Claude requests your confirmation before it sends or forwards an email, sends a Teams message, or sets an automatic reply. It also asks before it creates, changes, deletes, or responds to a calendar event. This confirmation step applies outside the "Automatically approve" and "Skip all approvals" modes. It also stops for any tool on Always allow, a per-tool choice that lets Claude use that tool without asking; whether you can pick Always allow depends on your plan and, on Team and Enterprise, on your admin's settings.